**Q: I defined our Claude Code marketplace inline instead of pointing at a repo, and `/status` says one of its skills is ignored. `allowManagedPermissionRulesOnly` is on. What's wrong with my entries?**

A marketplace defined inline with the `settings` source has to meet conditions on its plugin entries. First, omit `command` plugin entries, the kind where Claude Code runs a command and installs the output. Second, review every `npm` plugin entry:

- Give it a `registry` field.
- Use a bare `package` name, such as `@example/formatter`.
- Keep any version, URL, or `npm:` alias out of the `package` value.

A version appended to the package name therefore breaks the condition, and so does a missing `registry` field.